Rewording a prompt can produce something that is only different, without being any better, and guessing cannot reliably tell the two apart. Developers working with the Claude API gain confidence that an edit really helped by testing each version the same way and comparing the graded results. The method that replaces this guesswork with measurement is the prompt evaluation workflow taught in Claude Academy's Building with the Claude API course.